`billing:attribution offline_access` is what a customer must approve for your app to receive a refresh token in Claude Platform Linked billing (beta), and the app needs **Offline access** turned on as well. The code exchange during linking returns the customer's OAuth tokens and a connection ID, where a connection is the record joining the customer's Claude organization to one of your user profiles. A customer whose approval lacked `offline_access` can approve a second time. That replaces their connection, and no unlink is involved.